**Trying a different prompt file for one Managed Agents session**

*I want to start a session from the terminal with an existing agent, but with the system prompt swapped for a draft on disk. How do I pass it with `ant`?*

Give `ant beta:sessions create` the whole agent object as a flag, with type `agent_with_overrides`, your agent's ID in place of `...`, and an `@` reference for the prompt:

```sh
--agent '{type: agent_with_overrides, id: ..., system: "@./prompt.txt"}'
```

In this structured flag value, the Anthropic CLI swaps `@./prompt.txt` for the file's contents. Don't move the object into a stdin body: `agent.system` is one of the nullable strings inside an object that a stdin body can't load from a file, so the path itself would be sent as text.